With strict tool use, the Claude API feature that makes tool inputs follow a JSON Schema once `strict: true` is set, protected health information (PHI) has one proper location: message content. Message content means prompts and responses, and HIPAA safeguards protect it. The compiled form of a tool's `input_schema` is cached separately and does not receive the same PHI protections, so an application that handles PHI keeps it out of the schema entirely.